**How to Track Down Values for a Unity App on the Zoom Video SDK**

The environment variables of a Unity app built on the Zoom Video SDK do not all come from one place. The Video SDK Unity reference in the Zoom Plugin, a partner-built Claude plugin in the GitHub repository anthropics/knowledge-work-plugins, names an origin for each. The steps below follow three variables to three different origins.

1. **Open Zoom Marketplace for the key.** `ZOOM_VIDEO_SDK_KEY` is required. The reference describes it as part of the Video SDK credential pair, intended for server use. The path to it is Zoom Marketplace -> Video SDK app -> App Credentials.

2. **Check your own backend for the token URL.** `VIDEO_SDK_TOKEN_ENDPOINT` is also required, but the reference does not point to Zoom Marketplace for it. It holds the URL from which the Unity app fetches its token, and the place to look is given as "Your backend deployment config". The value depends on how you have deployed your backend.

3. **Let the app produce the session name.** `VIDEO_SDK_SESSION_NAME` is marked "Runtime" rather than required. It is the session/topic identifier, and the reference says that it is "Generated by game/app workflow". There is no credentials page to copy it from, since the game or app creates it.

When one of these values is missing, its origin tells you where to go. A missing key sends you to the App Credentials of your Video SDK app, a missing token endpoint sends you to your backend's deployment configuration, and a missing session name points to the game or app workflow that should have generated it.